**Why the tool runner no longer sends its own summarization request**

An extra request from the client used to be the way the TypeScript and Ruby tool runners condensed a conversation with Claude. After an upgrade to the SDK versions built on Claude API version `2026-10-21`, the runner no longer has that ability: client-side compaction is removed in both SDKs. The API now does the summarizing on its side, a feature called server-side compaction, and this is what TypeScript and Ruby code should configure in place of the old mechanism.